A company that writes weather briefings for drone pilots calls Claude through Google Cloud, while its sister product uses AWS. The shared platform engineer wants one checklist for pulling in the cases that Anthropic sends for review, and asks whether both products can do it at all.

Both can. Those cases are Safety Cases, and the Safety Cases API lists them, reads them, and responds to them over HTTP. It is offered on three platforms, in beta on each:

- the Claude API
- Claude Platform on AWS
- Claude Models on Google Cloud (Anthropic managed)

The first checklist item is identical everywhere. The Safety Cases API belongs to the Compliance API, so the Compliance API must be turned on before anything else is set up. After that step the lists diverge: a Console Admin API key on Claude Platform, IAM actions on AWS, and IAM permissions on Google Cloud.